A supervisor sitting beside a new reviewer wants to follow along as a request is processed and see which lookup is happening at each moment.

The `prior-auth-review-skill` in Anthropic's anthropics/healthcare repository displays a notification before and after each MCP connector call. Provider verification, for example, shows "Verifying provider credentials via NPI MCP Connector..." and then "NPI MCP Connector completed successfully - Provider verified: Dr. [Name]". Diagnosis code validation via the ICD-10 MCP Connector ends with a count of codes validated, and the policy search via the CMS Coverage MCP Connector ends with the ID of the policy found.

Procedure codes get the same treatment. The skill shows "Validating procedure codes via CMS Fee Schedule..." and afterwards "CPT/HCPCS codes validated via CMS Fee Schedule - [N] codes checked".